Incognito chats never have a value for a chat and session tag, and some apps give members no way to set tags. Usage from both sources still appears in reports from Claude Platform's Usage and Cost Analytics API (in beta, header `analytics-usage-cost-2026-08-24`), together with usage from any other chat or session that lacked a value. An organization that requires the tag should still expect it. All of this usage lands in rows where `tags.claude_apps` is `null`.